**I set a workspace's rate limits and verify the result by reading `group_type`. Still valid?**

Newish to the Claude Admin API. We're about to switch to API version `2026-10-21`.

**Answer:** That read will find nothing after the switch. The value moved from a top-level `group_type` field into a nested object, so you read `type` inside `group`:

```python
# 2023-06-01
limit["group_type"]

# 2026-10-21
limit["group"]["type"]
```

The move covers the response to setting a workspace's rate limits, plus the list responses for both organization and workspace rate limits. Leave your request URLs alone: the rate-limit list endpoints accept the `group_type` query parameter exactly as they did before.